**Q: After `/new-sdk-app` generates my project, does anything double-check the setup, or am I on my own?**

There is a check. The `/new-sdk-app` command belongs to the Agent SDK Development Plugin (`agent-sdk-dev`) in Anthropic's `anthropics/claude-plugins-official` repository, and it scaffolds new Claude Agent SDK applications. Once all files are created and dependencies are installed, the command instructs Claude to launch a verifier agent, which validates that the application is properly configured and ready for use. The project's language decides which verifier runs:

- TypeScript projects: `agent-sdk-verifier-ts`
- Python projects: `agent-sdk-verifier-py`

The timing is part of the instruction: the verifier comes after file creation and installation, and the getting-started guide comes only after setup is complete and verified.